**Q: I've ended up with several versions of an ElevenAgents agent, and one is clearly doing better. What can the ElevenLabs plugin for Claude do to help me build on the winner and get it in front of people?**

The plugin's listing in the Claude marketplace describes three capabilities that fit this job. First, you can compare configurations, which lets you set your ElevenAgents agents' setups against each other. Second, you can duplicate your best performers, so the strong agent can be copied. Third, you can get shareable widget links to deploy your agents. ElevenAgents is the ElevenLabs product for AI voice and chat agents, and the plugin connects Claude to your ElevenLabs workspace so that all three steps can happen in your chat.